**Q: Which skills in Anthropic's Small Business plugin handle setup and building things, and do they depend on any connected tools?**

Four skills make up the group called "Build & meta," and none of them requires a connector.

- `build-agent` optionally uses whatever it builds against.
- `build-connector` optionally uses Emergent and Zapier.
- `smb-onboard` can use any connector, and without them it runs as an interview that recommends what to connect.
- `brand-style` can optionally read the business's website via WebFetch. Otherwise it works from a plain-words description of the brand, and if the owner skips that, it uses the house default.